**What is the `.anthropic-memory-store` file?**

*There's a dotfile named `.anthropic-memory-store` in each memory folder of my self-hosted sandbox. It looks like clutter. Can my cleanup script delete it?*

Exclude it from your script. In self-hosted Claude Managed Agents (beta) sandboxes, every memory store directory holds this marker file, and it is what ties the directory to its store.

If the marker has been removed or altered while the directory still contains files, two things go wrong. The worker stops syncing that directory, and it leaves the directory behind when it finishes with the session. A leftover directory matters later, because a worker fails a work item when something already exists at a store's mount path.